The Civitatis plugin for Claude, which helps travelers find tours and activities, responds to a question about a city with an interactive carousel of top-rated activities. The carousel shows prices, duration and categories. A user can filter the results by type, with options such as walking tours, museums, food experiences, free tours and more.